**Q: A teammate's repo has a `.claude/rules/` folder. Does Claude Code really support that, and since when?**

It does. Support for `.claude/rules/` was added in Claude Code 2.0.64, released December 10, 2025, and the memory page at https://code.claude.com/docs/en/memory has the details.

Two other changes in 2.0.64 are worth knowing. That release made auto-compacting instant. It also changed the `/stats` command to provide statistics about your Claude Code use, such as your favorite model, a usage graph, and your usage streak. Running `claude --version` shows which version you have installed, which you can compare with 2.0.64.